**`ANTHROPIC_FOUNDRY_API_KEY`**

`ANTHROPIC_FOUNDRY_API_KEY` is the environment variable that gives a self-hosted Claude Managed Agents server a Microsoft Foundry API key when `inference.provider` is `foundry`. In the Docker Compose stack, pass the variable to the server. On Kubernetes, put it in the `cma-server-upstream` Secret. That Secret has a different name when your server values file contains `earlierNames: true`.